A finance director is setting up a newly acquired foreign subsidiary. He holds its trial balance and needs it matched to the entity's accounts, and he must learn the country's employer and sales-tax rules.

The Arfiti plugin for Claude includes three agents that fit these jobs. `balance-sheet-analyzer` takes a balance sheet or trial balance document, extracts structured account lines, maps them to the entity's chart of accounts and detects what additional data is needed. `payroll-specialist` researches a country's payroll taxes and contributions, their brackets and ceilings, the authorities an employer pays, and statutory per-diem and mileage limits. `tax-researcher` covers indirect taxes (VAT/GST/sales tax), tax authorities and jurisdictions, filing forms and calendars, and withholding tax on payments. Both research agents work from official sources.